A front-end developer is mocking up an admin dashboard panel that shows one person's membership in a Workspace. The backend isn't connected yet, so she needs realistic sample data to build against.

The data will come from the Claude API's Get Workspace Member endpoint, `GET /v1/organizations/workspaces/{workspace_id}/members/{user_id}`, which returns a `WorkspaceMember` object. Its documented 200 response makes a suitable fixture:

```json
{
  "type": "workspace_member",
  "user_id": "user_01WxYzAbCdEfGhJkMnPqRsTu",
  "workspace_id": "wrkspc_01AbCdEfGhJkLmNpQrStUvWx",
  "workspace_role": "workspace_admin"
}
```

Four fields appear in this example: `type`, `user_id`, `workspace_id` and `workspace_role`. Her panel can show `user_id` for the person, `workspace_id` for the Workspace and `workspace_role` for the role that the person has in it.